**A temporary stop for failing Auto mode turns**

While an LLM gateway doesn't yet meet the requirements for the provider's Auto mode review, every Auto mode turn in Claude Desktop on third-party (3P) can fail. Turning off server-side Auto mode checks stops those failures, but only for as long as the built-in safety check is still available; once that check ends, this step alone no longer works. The setting to change is `inferenceGatewayAutoModeServerChecks`, with the value `false`.